Most of a museum's exhibit captions are drafted by a technician who works in the terminal and likes the `ant` CLI. The museum now wants those Claude calls sent to `https://bedrock-mantle.us-east-1.api.aws/anthropic/v1/messages` with AWS credentials, and he is searching for the command-line flag that signs them.

The `ant` CLI does not sign requests for Amazon Bedrock's `bedrock-mantle` endpoint. To reach that endpoint, which serves Claude through the Messages API, he has two options. cURL signs requests with `--aws-sigv4 "aws:amz:us-east-1:bedrock-mantle"` and `-u "$AWS_ACCESS_KEY_ID:$AWS_SECRET_ACCESS_KEY"`. An SDK client works too, such as `AnthropicBedrockMantle` in Python or TypeScript.

If staying in the CLI matters more, it can call Bedrock's other endpoint, `bedrock-runtime`, which hosts the `InvokeModel` and `Converse` APIs.